**I assumed every MCP tunnel in our organization would be offered when I set up a Managed Agents agent. Mine isn't. What decides the list?**

Two conditions decide it: the tunnel must belong to the workspace currently selected, and it must have an active CA certificate. MCP tunnels on Claude Platform (research preview) are workspace-scoped, not listed across the whole organization.

In the Claude Console, use the sidebar's workspace picker to select the workspace that holds the tunnel. Open the **Create session** dialog box and select **Create new agent**. Under **MCP servers**, click **MCP server**, open **Select a server** on the card that appears, and choose the tunnel from the top of the list. If it is still absent, register a CA certificate on the tunnel's detail page.